With six one-line points drafted for the front page of his first coverage report, a junior analyst asks his mentor whether the list is in the expected shape. It is not, by the standard of the report template in the initiating-coverage skill, part of the equity-research plugin in Anthropic's anthropics/financial-services repository.

The template's Page 1 holds 3-4 detailed bullets, and the fourth is optional. Each one uses the ■ character and opens with a bold topic header capturing the main point. After the header come 3-5 sentences of explanation with specific numbers, comparisons and analysis. The pattern looks like this:

```
■ **[Second Topic Header].** [3-5 sentences of detailed explanation...]
```

To match it, the analyst would cut his six points to three or four and expand each into a short, quantified paragraph.